**Q: I want a Claude Code hook that trims noisy Bash output. I remember that replacing output in a PostToolUse hook only works for MCP tools. Is there a workaround?**

You don't need one, because that limit was lifted. Replacing tool output had been possible only for MCP (Model Context Protocol) tools until Claude Code 2.1.121 (April 28, 2026), which let PostToolUse hooks, the hooks that run after a tool is used, replace output for all tools. That includes the Bash tool.

The field to use is `hookSpecificOutput.updatedToolOutput`: your hook supplies the replacement output there. On versions older than 2.1.121 the MCP-only restriction you remember applies, so run `claude --version` before building on it.